"We could focus on what we do best, building exceptional developer experiences and tool integrations, while leveraging Claude's inference power for the agentic core." The speaker is Andrew Filev, founder of Zencoder, quoted in an Anthropic case study. His company already had years of experience building AI agents and an agent core of its own. It quickly added Claude Code next to that core using the Claude Code SDK, which served as a complement to what Zencoder had built, not a replacement.